**External attachments with Asana's `POST /attachments`**

`POST /attachments` in the Asana REST API accepts an external link as well as an uploaded file. For a link, the asana-api skill in Anthropic's claude-tag-plugins repository says to send four curl `--form-string` fields:

```
resource_subtype=external
parent
url
name
```

The first field has the fixed value `external`, and `parent`, `url` and `name` go with it in the same request.